**Q: Somebody on my team submitted a request to raise a spend limit, and it's still waiting. I'd rather not click around in a UI. Am I right that I can say yes to it through the Claude API?**

Yes. The Claude API has an endpoint that approves a pending spend limit increase request. It is a `POST` to the request's own path with `/approve` at the end:

```
POST /v1/organizations/spend_limit_increase_requests/{spend_limit_increase_request_id}/approve
```

Put the request's ID in place of `{spend_limit_increase_request_id}`. The operation is defined for requests that are pending, which is one of three statuses alongside `"approved"` and `"denied"`. An approval made by calling this endpoint is recorded with the resolution `decision`, as opposed to `auto_approval`, which marks requests approved automatically under the organization's auto-approval setting.